**`Button` props that the VS Code extension ignores**

A `Button` in a Claude Code mod, which is a plugin whose `ui.render` hook returns a tree of elements, loses the effect of seven props in the VS Code extension: `hotkey`, `plain`, `autoFocus`, `action`, `hover`, `variant`, and `role`. The extension draws the button as if those props had been left out. As a result, a VS Code user presses the button with a click, or with Enter once it has focus.